To search for jailbreaks against what Anthropic currently has live, a tester needs access that mirrors both the latest, most advanced model and the classifiers running on it. Anthropic supplies that access at no cost in the form of a model alias. It may be used only for authorized red-teaming activities and for nothing else. The alias is available to participants accepted into the Model Safety Bug Bounty Program, which Anthropic runs through HackerOne.